**No separate call launches a Managed Agents workflow**

Developers who want Claude Managed Agents to spread a large job across many agents don't make an extra API request for it. The session's agent makes that decision itself, based on the work described in a `user.message`. To steer it, say when such a run is appropriate, either in the message or in the system prompt. A permission policy won't gate the launch, because policies govern only the tool calls made by the agents inside the run. What the agent launches is called a workflow run, from the beta dynamic workflows feature (`multiagent_20261001` type, unavailable on Amazon Bedrock).